**Claude as a planning aid for its own rollout**

Claude can help admins plan a Claude for nonprofits rollout. Using Claude to facilitate planning is an implementation tip for Activation, the second rollout phase, which covers first users and early wins. A suggested prompt asks for a month-long pilot plan for one team:

```
Help me design a 30-day pilot plan for introducing Claude to our fundraising team. Include milestones, success metrics, and potential challenges.
```